`claude plugin install` in Claude Code says why when it installs nothing new. A plugin already installed at that scope produces a line such as `Plugin "formatter@my-marketplace" is already installed (scope: project)` and exit code `0`. Declining the prompt for a command source, an entry that runs a command to install the plugin, prints `Aborted.` with exit code `1`. Declining a `headersHelper` prompt, or being unable to confirm it without a TTY, prints `Aborted — the command was not run.` and also exits `1`.